**Q: Preamble: limiting or not? What does `/claim-chart` do?**

The `/claim-chart` skill in the litigation-legal plugin of Anthropic's claude-for-legal repository treats whether a patent claim's preamble, its introductory language, is limiting as a question of claim construction. It cites *Catalina Marketing Int'l, Inc. v. Coolsavings.com, Inc.*, 289 F.3d 801 (Fed. Cir. 2002) on the point. While parsing the claim, Claude is told to flag `preamble-limiting: unresolved` unless the construction order resolves the question. Without such an order, the chart marks the issue as open.